**Pairing session: long reports with the Claude Python SDK**

Two engineers were looking at a service that generates long reports with `claude-opus-5-6` over the Claude Messages API.

"I was about to write my own code for stitching events together," the newer one said.

Her colleague suggested using what the SDK ships with, since its built-in message accumulation and error handling are the recommended base for recovering from streaming errors. He pointed to a call that streams internally and hands back the complete `Message`:

```python
import anthropic

client = anthropic.Anthropic()

with client.messages.stream(
    max_tokens=128000,
    messages=[{"role": "user", "content": "Write a detailed analysis..."}],
    model="claude-opus-5-6",
) as stream:
    message = stream.get_final_message()
```

"Suppose we also enable Resumable Messages, the beta feature," she said. "What changes if a report reaches `max_tokens`?"

He explained that the stream would finish with a stop reason, as it would on reaching the server timeout. A resumption token in the `message_delta` event means the stream can be resumed. He added a warning that the server timeout sometimes ends in a `timeout_error` rather than following that path.

"And if the request that sends the token fails in turn?"

"Then we send that same request once more, with the token unchanged."

She raised the nightly job last: thousands of reports that no one reads until morning. He said that workload points to batch processing, which handles large request volumes asynchronously and is the fit when real-time responses are not needed.